# Worked example: four requests after one change

An application on `claude-opus-5-6`, a model with preserved thinking, has a conversation holding two thinking blocks. Its code then changes, once, content that sits before both blocks. The Claude API's prefix check, which tests whether the content before a block is what it was when Claude produced the block, now fails for both.

Request 1 is rejected with the 400 error "bound to a different conversation". From request 2 onward, the application sets `thinking.block_binding.prefix_mismatch_behavior` to `"drop_block"` and sends the beta header `thinking-binding-controls-2026-08-01`.

| Request | Dropped | Kept | New |
|---|---|---|---|
| 1 | none, 400 error | none | none |
| 2 | thinking 1, 2 | none | thinking 3 |
| 3 | thinking 1, 2 | thinking 3 | thinking 4 |
| 4 | thinking 1, 2 | thinking 3, 4 | thinking 5 |

Request 2 succeeds, and its `input_transformations` array names each block the API dropped, here blocks 1 and 2. Those two are dropped again on requests 3 and 4, while blocks produced after the change accumulate and survive.

The recovery has costs. The prompt cache is invalid starting at the first dropped block. `claude-opus-5-6` can also spend additional output tokens reconstructing reasoning that is no longer readable to it, and quality and latency can shift.

Suppose instead that the code changes something on every turn. Each request then loses the thinking from earlier turns, and the increase in cost recurs every time. Run evals on your own workload to see how large the effect is before depending on `"drop_block"`.